A build engineer new to on-call duty wants to see what a tidy investigation looks like when CI tests start failing. Anthropic's GitHub repository anthropics/oncall-kit, an unmaintained reference implementation for putting Claude in a team's incident channel, holds a short example in `test-fixtures/corpus/threads/INC-2011.md`. The thread is labeled "FICTIONAL — test fixture", so it records no real outage.

It opens with a `ci-failure-rate` alert at 14:38 on 2026-06-25. The responder, Priya Shah, scopes the failure rate by pipeline, six hours against yesterday:

```
sum(ci.test.failures) by (pipeline)
```

Priya then checks the releases feed and merges to `ci/` paths in the last two hours, and reads one full failure log rather than only its summary. The root cause is "runner image update env regression (second time)" and the fix is to pin the image. At +26m, metrics are back to baseline and Priya resolves the incident.